**Q: Can I get a dedicated key for deselecting text in Claude Code's fullscreen mode? I'd really like it to be Esc.**

Yes. Claude Code has a keybinding action named `selection:clear` for this. It has no default binding, so no key triggers it until you assign one.

In the normal prompt view of fullscreen rendering, a research preview, some keys leave an active selection highlighted: `Esc`, `PgUp`, `PgDn`, `Ctrl+Home`, `Ctrl+End`, and modifier combinations such as `Shift` with an arrow key. A key bound to `selection:clear` overrides that. Claude Code clears the selection when you press it, even when the key is `Esc` or another key that would otherwise keep the selection.